**I assumed a Claude Science chat is tied to a single machine. Can I use my laptop and a server together? What about two clusters?**

A chat can use more than one machine. Your own computer and a machine connected with remote control, the one-command connection over HTTPS, can both be used in the same Claude Science chat.

For jobs on more than one server or cluster in the same chat, connect over SSH from the Claude desktop app. Over SSH, Claude runs shell commands as you, without a sandbox, and your computer must stay awake with the app open.

Chats moved from the old Claude Science app are an exception: in most of them, a remote control machine replaces your own computer, and you can't switch back.